**Q: How do I keep Claude Code from deciding to run my release skill by itself?**

Add `disable-model-invocation: true` to the frontmatter of the skill's `SKILL.md`. Claude then can't start the skill on its own, which is what you want for a workflow with side effects. This example, saved as `.claude/skills/release/SKILL.md`, runs only when you type `/release`:

```markdown
---
name: release
description: Cut a new release. Bumps the version, writes the changelog entry, tags it and pushes the tag so CI can publish.
disable-model-invocation: true
---
1. Make sure you're on main with a clean tree. If not, stop and ask.
2. Run `pnpm changeset version` and commit the result.
3. Summarize the PRs merged since the last tag into CHANGELOG.md, one line each, user-facing changes only.
4. Tag `v<new version>` and push the tag. CI publishes from there, never publish from your machine.
```